Before switching on several ways of trimming his agent's context, a backend developer at a market-research firm wonders whether they will all do the same job at once.

With the Claude API's tool-result clearing (dropping old tool output), compaction (summarizing the conversation) and memory tool (notes in persistent storage), each activates for its own reason. A Claude Cookbook demo from March 20, 2026 showed this using the `context-management-2025-06-27` and `compact-2026-01-12` betas, with demo-only triggers of 200,000 tokens for clearing and 180,000 for compaction. The first batch of file reads reached about 167K tokens, below both triggers, so neither edit fired. When the second batch pushed context past about 330K, clearing removed the earliest reads, and compaction condensed what remained into roughly 2,839 tokens. Memory worked throughout: the agent checked `/memories` at the start and saved notes for future sessions.